How Claude went about writing an exploit for a Firefox flaw was the topic of a detailed Anthropic article published on March 6, 2026. By Anthropic's account, Claude had itself discovered the flaw, which was one of the vulnerabilities it found in Firefox. The article reverse engineered the exploit, and the vulnerability it targeted was CVE-2026-2796.